`invalid_scope` and `access_denied` appear among the common Zoom OAuth errors in the Zoom plugin's authentication guide, which is part of Anthropic's knowledge-work-plugins repository. According to the guide, `invalid_scope` signals that an unauthorized scope (a requested permission) was asked for, and the solution is to request only approved scopes. The error `access_denied` means the user denied permission, and the app should handle it gracefully.